# Code review: usage guidance in an MCP travel server

**Change under review.** A developer maintains a Model Context Protocol (MCP) server, protocol version 2026-07-28, that exposes the tools `searchFlights`, `searchHotels` and `bookVacation`. To make the model search before it books, the developer wrote the rule into `serverInfo`, the object that identifies the server:

```json
{
  "name": "travel-server",
  "version": "1.0.0",
  "description": "Call searchFlights and searchHotels before bookVacation."
}
```

**Comment 1: wrong field.** The `description` in `serverInfo` serves display and logging. It isn't addressed to the model. Advice on using the server as a whole belongs in `instructions`, which the server can return in its `server/discover` result. The value is a plain string, and it can carry both the call order and a time limit:

```json
{
  "instructions": "Call searchFlights and searchHotels before bookVacation. Search results expire after 10 minutes."
}
```

**Comment 2: moving the text is not enforcement.** The AI application can add `instructions` to the model's context, but the model might never see them, or might see them and not follow them. Permissions and limits have to be enforced in the server's code. Please make the implementation of `bookVacation` apply the 10-minute expiry itself, and keep the string as guidance.

**Comment 3: confirmation before booking.** The AI application requests the user's approval where necessary before actions take place. The server has its own route as well: through elicitation, it can ask the user directly. In the travel scenario, `bookVacation` uses elicitation to have the user confirm before the flights and hotel are booked. Consider adding that step here.

**Verdict:** changes requested.